**If I build an agent on the Messages API, does it handle the looping for me? And which approach does the Academy context course teach with?**

No, the looping is your job. On the Messages API, you write each request to Claude yourself, and you also write any agent loop your application needs. That is the approach used in the lessons of the Claude Academy course on giving Claude the right context. Its agent lessons assume you already know tool calls and the agent loop, both of which Claude Platform 101 teaches.

The Messages API is one of two ways to build with Claude. If you want the loop run for you, the other way is Claude Managed Agents, now in beta, which runs the loop and tools on your behalf.